Thinking in the Claude API, the reasoning that Claude does before it writes an answer, is billed as output tokens. The charge covers all of the thinking, and visibility makes no difference to it. A response whose thinking blocks have no text and a response whose blocks hold a readable summary are both billed for the full thinking.